**Need a managed config for Claude Code: channels on, Telegram only. What does it look like?**

Put two keys in `managed-settings.json`:

```json
{
  "channelsEnabled": true,
  "allowedChannelPlugins": [
    { "marketplace": "claude-plugins-official", "plugin": "telegram" }
  ]
}
```

`channelsEnabled` allows channels, through which plugins push messages into Claude Code sessions, for your organization. Team and Enterprise plans, and Anthropic Console accounts with managed settings, need it set to `true`. `allowedChannelPlugins` then replaces the default Anthropic allowlist with your own, here only the `telegram` plugin from `claude-plugins-official`, the official Anthropic marketplace. Both keys are managed-only, so they belong in the settings that your organization deploys.